# Design note: Claude Code on Amazon Bedrock behind an LLM gateway

**Goal.** Several teams will use Claude Code through Amazon Bedrock. We want each team's usage visible in one place, with budgets we define ourselves.

**Decision 1: add an LLM gateway.** An LLM gateway is a service that stands between Claude Code and the cloud provider and takes care of authentication and routing. Cross-team usage tracking, custom rate limiting or budgets, and centralized authentication management are the reasons to run one, and we need the first two. Claude Code is directed to a gateway by a base URL environment variable: `ANTHROPIC_BASE_URL`, `ANTHROPIC_BEDROCK_BASE_URL`, `ANTHROPIC_AWS_BASE_URL`, `ANTHROPIC_VERTEX_BASE_URL`, or `ANTHROPIC_FOUNDRY_BASE_URL`. Our Bedrock route uses `ANTHROPIC_BEDROCK_BASE_URL`.

**Decision 2: pin model versions.** Left unpinned on a cloud provider, a Claude Code model alias resolves to the default built into Claude Code for that provider. That default can trail the newest release, and it may not yet be enabled in our account. We will set these four variables so that we choose when developers move to a new model:

- `ANTHROPIC_DEFAULT_FABLE_MODEL`
- `ANTHROPIC_DEFAULT_OPUS_MODEL`
- `ANTHROPIC_DEFAULT_SONNET_MODEL`
- `ANTHROPIC_DEFAULT_HAIKU_MODEL`

The same advice holds for Google Cloud's Agent Platform, Microsoft Foundry, and Claude Platform on AWS, should we add one later.

**Known limitation of gateway routing.** For an organization that uses customer-managed encryption keys (CMEK), routing Claude Code through an LLM gateway or a custom `ANTHROPIC_BASE_URL` has a consequence: CMEK does not cover Claude Code's operational telemetry on those sessions. Telemetry can be switched off for all developers by delivering `DISABLE_TELEMETRY` through managed settings.